# Design Note: A Two-Stage Support Inbox on Claude Haiku 5.5 and Claude Sonnet 5.6

**Problem.** A retailer receives thousands of support messages a day in several languages, some with screenshots. Each message needs a category within moments, and some need a drafted reply.

**Shared capabilities.** Claude is Anthropic's family of large language models, and the newest four are Claude Fable 5.2, Claude Opus 5.6, Claude Sonnet 5.6 and Claude Haiku 5.5. Every current model accepts text and images, writes text, works across languages and can use tools. Screenshots and mixed languages therefore rule out none of them, and the choice rests on speed and cost.

**Stage 1: sorting.** Claude Haiku 5.5 is meant for high-volume, latency-sensitive jobs such as classification, extraction and routing. Its comparative latency is Fastest, and its price starts from $0.10 per million input tokens (MTok) and from $0.50 per output MTok.

**Stage 2: drafting.** Claude Sonnet 5.6 gives the best combination of speed and intelligence. It is rated Fast and costs $2 per input MTok and $10 per output MTok.

**Alternatives.** Claude Opus 5.6 ($4 input, $20 output) and Claude Fable 5.2 ($8 input, $40 output) are both rated Moderate. Batch API requests cost 50% less than base prices, so a backlog of old messages could be sent that way.

**Caveats.** The latency labels only rank the current lineup. Real response time depends on prompt length, output length and thinking effort. On the Claude API, the effort parameter defaults to `medium` for Claude Haiku 5.5, Claude Sonnet 5.6 and Claude Opus 5.6, and to `high` for Claude Fable 5.2. Either stage must set effort explicitly to run at another level.